**Q: GetYourGuide on Claude: big tourist sights only?**

Not according to its Claude marketplace listing. GetYourGuide does name famous sights there, giving the Colosseum and the Eiffel Tower as examples of iconic landmarks, but it describes a range that runs from those landmarks to "hidden local gems". The listing also groups experiences by interest and names culture, food, adventure and nature, followed by "and more", so those four categories are not presented as a complete list. By GetYourGuide's description, a traveler interested in food or nature is within scope, as is one who wants a major monument.